# Worked Example: One Launch on LinkedIn and TikTok

A marketer wants to promote a product on two platforms and has added Social Ads by OG, a Claude marketplace plugin for creating, managing and reporting on TikTok, LinkedIn, Meta (Facebook and Instagram), Snapchat, Pinterest and Reddit ads in Claude. The plugin acts on her live accounts. The example follows the behavior stated in the plugin's listing.

**LinkedIn.** She asks for a new campaign aimed at senior staff in one industry. Seniority and industry are both targeting options of the plugin's `linkedin-ads` component, alongside job title, function and company. The same component deals with campaign groups and with campaigns (ad sets). For the ad itself she picks sponsored content; text ads, Company Page posts and dark posts are also within its scope. The new LinkedIn campaign starts as a draft.

**TikTok.** Her team already has a post that she wants to run as an ad, so she asks for a Spark ad, which the `tiktok-ads` component builds from an existing post. Had she needed fresh material, the component also supports video and image uploads. It covers campaigns, ad groups and ads, as well as identities, pixels and events, lead forms, direct message and WhatsApp ads, and Smart+. The new TikTok campaign starts paused.

**A later change.** Some days afterward she asks to alter the budget of a campaign. Account changes in Social Ads by OG show a preview first, so she sees the proposed change before it is made.

The two campaigns began in different states: a draft on LinkedIn and a paused campaign on TikTok.